**Do I have to stitch stream events back into a Message by hand?**

*I was about to write code that merges Claude stream events into one response object. We use several languages. Surely something exists already?*

It does. Each of these Anthropic SDKs has a message-accumulation helper, which gathers all events of a Messages API stream into the complete `Message` object:

| SDK | Helper |
|---|---|
| Python | `stream.get_final_message()` |
| TypeScript | `stream.finalMessage()` |
| Ruby | `stream.accumulated_message` |
| C# | `.Aggregate()` |
| Go | `message.Accumulate()` |
| Java | `MessageAccumulator` |
| PHP | `MessageAccumulator` |
| Rust | `.accumulate()` |

Open the request with the SDK's streaming call, then use the helper for your language. Java and PHP share the name `MessageAccumulator`, while the others each spell theirs differently.